**Case study: planning a research agent for a Go service**

A small team wanted a research assistant built on Claude Managed Agents, which is in beta, and their backend used the Go SDK. Before writing code, they mapped each requirement to a field of the agent, the reusable configuration that sessions run from.

The two mandatory fields came first. `name` received a readable label, "Research Assistant", and `model` received `claude-opus-5-6`. In Go these are spelled `Name` and `Model`.

Capabilities took three fields. The pre-built agent tools and one custom tool both went into `tools` (`Tools` in Go), a field that combines pre-built agent tools, MCP tools and custom tools. A third-party capability offered through a Model Context Protocol server went into `mcp_servers`, which lists servers that provide such capabilities in a standardized way. The team's domain knowledge fit `skills` (`Skills`), which delivers domain-specific context with progressive disclosure.

One engineer had written `McpServers` in the plan. That is the C# spelling. Go uses `MCPServers`, while Java and PHP use `mcpServers`. A teammate who maintained a Ruby script noted a similar quirk there: the system prompt field is `system_`, compared with `System` in Go and C#.

Delegation raised the last question. The `multiagent` field (`Multiagent`) lets an agent hand work to other agents, either as subagents or in dynamic workflows, and optionally consult an advisor model. The team wanted subagents only, so they recorded that the `multiagent_20261001` type has dynamic workflows on unless they are disabled.

They finished with two optional fields: `description` (`Description`) to say what the agent does, and `metadata` (`Metadata`) for arbitrary key-value pairs used in their own tracking.